**Who writes `user.custom_tool_result`**

`user.custom_tool_result` is the Claude Managed Agents (beta) event that carries the result of a custom tool call. With async tools, where the agent makes calls from short scripts that it writes and keeps working meanwhile, this event has three possible authors. Your client sends it when a tool completes, the server writes it when it closes a call, and a script can send it. Seeing the event on the stream doesn't prove your client sent it.